During a design review, a tech lead hears two claims: that the team must stop signing its meeting joins because Zoom retired that method, and that the bot needs credentials from someone invited to each call. The bot-authentication reference in the partner-built Zoom plugin for Claude lists both as common mistakes.

On the first, only the JWT App Type, a Zoom app type for REST API authentication, is deprecated. The JWT signature, generated from SDK credentials to authenticate the Meeting SDK, is not, and Meeting SDK apps keep using it.

On the second, a ZAK (Zoom Access Key) token does not have to come from a meeting participant. Any Zoom account's ZAK works, so the fix is a single service account, such as `meeting-bot@company.com`. The lead keeps the signature code and drops the plan to collect ZAK tokens from participants.